# Which request form to use for Get Compliance Settings: Claude API or Claude Platform on AWS

Get Compliance Settings reports whether the Compliance API is enabled for an organization. The path `/v1/organizations/compliance_settings` is the same in both environments described here, while the host and the authentication differ. Choose according to where you access Claude.

**If you call the Claude API directly,** use `api.anthropic.com` and a bearer token:

```bash
curl https://api.anthropic.com/v1/organizations/compliance_settings \
    -H 'anthropic-version: 2026-10-21' \
    -H "Authorization: Bearer $ANTHROPIC_API_KEY"
```

**If you work on Claude Platform on AWS,** use the regional host and sign the request with AWS SigV4, the signing scheme that curl applies through `--aws-sigv4`:

```bash
curl https://aws-external-anthropic.$AWS_REGION.api.aws/v1/organizations/compliance_settings \
    -H 'anthropic-version: 2026-10-21' \
    --aws-sigv4 "aws:amz:$AWS_REGION:aws-external-anthropic" \
    --user "$AWS_ACCESS_KEY_ID:$AWS_SECRET_ACCESS_KEY" \
    -H "x-amz-security-token: $AWS_SESSION_TOKEN" \
    -H "anthropic-workspace-id: $ANTHROPIC_AWS_WORKSPACE_ID"
```

| | Claude API | Claude Platform on AWS |
|---|---|---|
| Host | `api.anthropic.com` | `aws-external-anthropic.$AWS_REGION.api.aws` |
| Credentials | `Authorization: Bearer $ANTHROPIC_API_KEY` | Access key ID and secret access key through `--user`, signed with `--aws-sigv4` |
| Other headers shown | none | `x-amz-security-token`, `anthropic-workspace-id` |

In the AWS form, `$AWS_REGION` occurs in two places: the hostname and the signing string `aws:amz:$AWS_REGION:aws-external-anthropic`. Both commands send `anthropic-version: 2026-10-21`. That header is an optional string for this endpoint, so it plays no part in the choice between the two forms.